A person who wants to understand Anthropic's AI assistant Claude, learn its capabilities and work with it well on their own goals can take a course made for that purpose. Anthropic's education team presents it on Claude Academy under the name Claude 101. By the end, learners should know how to work with Claude both in Claude itself and in tools they already rely on.